`model` is an optional string argument of the `anthropic_rate_limits` data source in the Anthropic Terraform provider, which is in public beta. Setting it filters the result to the single rate-limit entry that contains that model. Full model names and aliases are both accepted. If the model is not found, or if it has no rate limits for the organization, the lookup returns 404.

```hcl
variable "model" {
  type = string
}

data "anthropic_rate_limits" "one_model" {
  model = var.model
}
```